**Yes, make these changes** is the confirmation in `/install-github-app`, the Claude Code command for quick setup of the Claude Code GitHub Action, shown when Claude Code lists its planned changes to the repository. After you select it, Claude Code pushes a branch containing the workflow files, already set to use your secret, and opens GitHub with a pull request ready to create. The workflows turn on once you create and merge that pull request. To test mentions, tag `@claude` in an issue comment.